**`egressProxyPacUrl` when the script can't be downloaded**

`egressProxyPacUrl`, the managed key that pins a PAC (proxy auto-configuration) script in Claude Desktop on 3P 1.44121.1 or later, falls back to direct connections if the script cannot be downloaded. The app connects directly, and the agent, which is the Claude Code engine that runs each session, gets no proxy. Combine the key with network-layer egress rules if a silent fallback to direct is not acceptable.